To save a step, a developer at a marketing agency proposes copying the firm's main signing key onto the server that connects its campaign tools to Claude. That server runs a Claude Enterprise MCP tunnel for which the agency supplies the certificate authority (CA) and its key.

The shortcut exposes the key. In this kind of install the CA key lives in the deployment: on Kubernetes, whoever can read the namespace's Secrets can read it, and on Docker Compose, so can whoever can read `data/`. The company CA should therefore stay out of the deployment altogether. The developer creates a separate CA used for this tunnel only, in a new, empty directory, adds it to the tunnel with an Owner, and deploys that one.